**Q: Which RFC should our security reviewer read to understand the flow and the error codes in Claude Platform OAuth?**

Start with OAuth 2.0, RFC 6749. Claude Platform OAuth follows it in three places: the authorization code flow, the token endpoint at `https://auth.claude.com/v1/oauth/token`, and error responses. Codes such as `access_denied` and `server_error` on your redirect URI are standard OAuth 2.0 errors.

Two caveats belong in the review. The error `user_profile_already_linked` is not part of RFC 6749. Also, some responses from the token endpoint, such as those during rate limiting or an outage, come in a different format that might not be JSON. Claude Platform OAuth is a beta service, so its endpoints, parameters, and behavior can change during the beta.